**`CLAUDE_CODE_ENABLE_SDK_FILE_CHECKPOINTING`**

`CLAUDE_CODE_ENABLE_SDK_FILE_CHECKPOINTING` is the environment variable that you must set for file checkpointing when you run Claude Code's `claude -p` directly. File checkpointing backs up files before the Write, Edit or NotebookEdit tools modify them, so that they can be rewound later. The Claude Agent SDK enables checkpointing for you, so the variable matters for direct CLI runs. A typical use sets it to `true` in front of a rewind command:

```bash
CLAUDE_CODE_ENABLE_SDK_FILE_CHECKPOINTING=true claude -p --resume <session-id> --rewind-files <checkpoint-uuid>
```